Once a project with Claude is finished, three questions help a person look back on it. Which kinds of descriptions produced the best outcomes? Did describing needs (Description) or evaluating responses (Discernment) take more effort, and for what reason? How did execution differ from the original plan, and what was adjusted? Claude Academy's AI Fluency course poses these as the reflection that follows its Description-Discernment loop exercise.